**Q: What's the recovery procedure for `thread_not_found` on an async tool result, and is it a one-time fix?**

Rebuild the conversation from the copy your code keeps and send it, with the result included, as a new create request for a Messages API message thread (beta). In the Python SDK:

```python
reply = client.beta.messages.create(
    model="claude-opus-5-6", max_tokens=16000,
    system=SYSTEM,
    tools=TOOLS,  # your tool definitions
    messages=history + new_messages,  # new_messages holds the result
    thread={"type": "create"},
    betas=["message-threads-2026-08-12"],
)
```

Don't count on it being the last time. The new thread expires like any other, 5 minutes after its last request, and on some threads every request that carries a later result returns the 404 again. Leave the handler in place for each result you send, and if most late results hit the error, send the conversation without `thread`.